The PHP backend of a bakery's order chat asks Claude to reuse its brief instructions. Every call succeeds, yet the developer can't tell whether reuse is happening, and her logs hold no warnings.

A clean log proves nothing with prompt caching on the Claude API. A prompt shorter than the model's minimum cacheable length is processed without caching even when marked with `cache_control`, and no error is returned. The evidence is in the response usage fields for tokens written to and read from the cache:

- API names: `cache_creation_input_tokens`, `cache_read_input_tokens`
- Java and PHP: `cacheCreationInputTokens`, `cacheReadInputTokens`
- C# and Go: `CacheCreationInputTokens`, `CacheReadInputTokens`

When both are 0, nothing was cached, and a prompt that is too short is the likely reason. She should log the two PHP fields and compare her prompt length with her model's minimum.